SEP-1302 (created 2025-08-05), which formalized Working Groups and Interest Groups in Model Context Protocol (MCP) governance, suggested retiring three Steering groups: Connection Lifetime, Streaming and Spec Compliance. It added a comment only on Spec Compliance, calling it a good idea but stale and noting that it would be good for someone to spearhead a new Working Group, the group type that produces deliverables.